By the time a person in security operations sees an anomaly alert about an AI agent, a triage agent should already have produced a structured disposition (query, think, report) for it. The alert therefore arrives with model-drafted triage context, and response procedures for common alert types are established alongside it. Anthropic's Zero Trust for AI agents guide sets this arrangement as Foundation, the first of its three tiers of automated response.